`gcloud auth login` or `gcloud init` should come before `gcloud auth print-access-token` when preparing cURL calls to Claude Models on Google Cloud (Google managed). The token command draws on the gcloud CLI's own login, so the CLI has to be signed in first. After that, it prints a token that cURL requests can use:

```bash
gcloud auth login
gcloud auth print-access-token
```